**Q: I need my app to pull video and sound out of a Zoom meeting on Windows, and I don't know what permissions that takes. Where should I read up?**

Start with the Raw Video Capture guide, `examples/raw-video-capture.md`, in the zoom-meeting-sdk-windows skill. The skill belongs to the partner-built Zoom plugin in Anthropic's knowledge-work-plugins repository, and this guide is its complete video workflow for the Zoom Windows Meeting SDK.

It covers three topics that bear on your question. One is the two approaches to capturing video, Recording and Streaming. Another is the permission requirements, which involve the host and OAuth tokens. The third is audio capture in PCM form. Screen share capture has its own guide, Share Raw Data Capture.